The training department of a logistics firm is moving its new course presentations to another tool. Its administrator wants trainers to stop starting presentations in Claude Desktop on 3P (third-party mode) while they keep fixing typos in the ones they already have. Poster and layout work should continue as before.

Two boolean managed-configuration keys, both available since version 4.16336.0, split this cleanly. `artifactsSlidesEnabled` ("Allow Slides") lets users make new slide decks, and `artifactsDesignEnabled` ("Allow Design") lets them make new designs. Each works only while Artifacts (`artifactsEnabled`) is on. With Slides off, existing decks can still be opened and changed, and with Design off the same is true of existing designs. The administrator sets:

```json
{
  "artifactsEnabled": true,
  "artifactsDesignEnabled": true,
  "artifactsSlidesEnabled": false
}
```